If an `org:admin` OAuth token works across Anthropic's Admin API but not for organization webhooks, look at the workspace it is bound to. A binding to anything other than the Default Workspace blocks `/v1/organizations/webhooks`. Possible fixes are an Admin API key (`sk-ant-admin...`), a token bound to the Default Workspace, or a token with no workspace binding. The last comes from running `ant auth login` under a new `ant` CLI profile with `--base-url https://api.anthropic.com` and `--scope "org:admin"`, adding no other scope.